Fixing one typo in a cached system prompt is enough to lose the cached version of that prompt on the Claude API. The same is true of a one-character edit to the tool definitions. Prompt caching does not tolerate small differences: the whole cache for the edited component, whether tools or system prompt, is invalidated, however minor the change was.